The diligence-issue-extraction skill in Anthropic's corporate-legal plugin (claude-for-legal repository) writes findings in exactly the format of the finding template in the practice CLAUDE.md, which follows the team's seed memo. If the seed memo used bullets, findings are bullets. The skill's example template, where VDR means virtual data room, is:

```
Issue #N: [Title]
Category: [request list category]
Severity: [level per house scheme]
Documents: [VDR path + doc name]
Finding: [what the document says and why it matters]
Recommendation: [price adjustment / indemnity / consent required / rep & warranty / walk]
```